December 22, 2026 and January 2027 are the two dates that QuickBooks users in Claude need to track. The first is when a retiring integration leaves Claude Marketplace, and the second is when it stops working. Both dates, given in the December 7, 2026 Claude changelog, apply to the older Intuit QuickBooks connector.